`BetaContentBlockParam` is the item type for content blocks on the beta `MessageCreateParams.builder()` in the Claude Java SDK. An image, for example, is built with `BetaImageBlockParam.builder()...build()` and wrapped by `BetaContentBlockParam.ofImage(...)`. Although the items have a `Beta` prefix, the method that receives them does not: it is `.addUserMessageOfContentBlockParams(...)`, and `addUserMessageOfBetaContentBlockParams` is the wrong name.

```java
// image is a BetaImageBlockParam
.addUserMessageOfContentBlockParams(List.of(
    BetaContentBlockParam.ofImage(image)))
```